**Rather than hard-coding `pptx` and `xlsx` in a dropdown, can my app ask the Claude API which skills exist? Which beta flag does that take?**

It takes none. The available Agent Skills are listed by this endpoint, with no beta header:

```
GET /v1/skills
```

Agent Skills are packages of task-specific instructions and files that Claude loads when relevant; Anthropic's pre-built `pptx`, `xlsx`, `pdf` and `docx` skills are examples. To use one on the Messages API, name it in the `container` parameter, as in `container={"skills": [{"type": "anthropic", "skill_id": "<id>", "version": "latest"}]}`, and include the `code_execution_20260521` tool. That `client.messages.create(...)` request needs no beta header either.